**Keeping the last word before anything lands**

Fatima is the release owner for a payments library that was just ported. She is willing to let an automated session clear the deferred items, but she worries about coming back to find changes already merged.

The post-parity burndown prompt, `prompts/06-post-parity.md` in Anthropic's Claude Code Migration Kit, ends its main work with a stop. It tells Claude: "Stop and show me the classification table and the per-fix parity results — nothing merges until I sign off."

Fatima receives two things. The classification table sorts every `BUG(port)`, `TODO(port)` and `PERF(port)` marker into "fix now" or "document and close", with one line of reasoning per call. The per-fix parity results come from re-running the parity referee on each fix-now change. She reads both, and under the prompt's rule nothing merges until she signs off.